A 400 error while continuing a `pause_turn` response from the Claude API's beta advisor tool can come from a missing resumption token. The advisor tool lets an executor model consult an advisor model, and its turns sometimes pause with that call pending. The token is the means of continuing such a response, and leaving it off can trigger the error, whenever the request enables the beta feature called Resumable Messages.